**URL image block (Claude Messages API)**

A URL image block points Claude at a picture by its web address. Its `source` object has `type` set to `"url"` and a `url` key holding the address. Because the request carries only that address, the calling code skips reading the file and base64-encoding it. The block sits in the `content` list of a user message; in Python it looks like this:

```python
{
    "type": "image",
    "source": {
        "type": "url",
        "url": "https://example.com/image.png"
    }
}
```